Spend, impressions, clicks, results and cost per result, broken out by campaign, ad group and individual ad, come through a native connection for one ad platform in the ad-manager skill of Anthropic's Small Business plugin. That platform is TikTok Ads, connected via the TikTok MCP. When the need is creative assets produced from a written brief, the available connector the skill names is Canva.